A single well-orchestrated page load, with reveals staggered through `animation-delay`, creates more delight than micro-interactions scattered around a page. That claim comes with practical directions for Claude about how to animate an interface: prefer CSS-only solutions when working in HTML, reach for the Motion library in React if it is available, and add scroll-triggering and hover states that surprise. The claim and the directions are the motion guidance in frontend-design, an example skill (custom instructions for a specific task) in Anthropic's article on creating Skills from November 19, 2025.